**A safety check that crashed and let the action through**

Priya built an agent on the Agent SDK that tidies a staging server. She wrote a callback that looks at each action before it runs and rejects the dangerous ones. One night the callback itself failed, and the action it was meant to inspect ran anyway.

Her callback is an Agent SDK hook callback, and a setting exists for this case. Claude Code 2.1.317 (November 3, 2026) added `onFailure: "block"` for Agent SDK hook callbacks. With it, a callback that fails blocks the action instead of letting it run.

Priya sets `onFailure: "block"` for the callback that guards her server. A crash in her own checking code now stops the action, which is the outcome she wanted when the check cannot give an answer. The option needs 2.1.317 or later.